**Q: The SDK continues paused turns for me, so there's no resume loop of mine to break out of. Where does cost control go?**

It goes in the SDK's own setting. When the SDK resumes automatically with Resumable Messages, the Claude API beta feature for continuing a paused turn, set its limit on resuming requests. A resuming request is each follow-up call that continues the turn.

That limit matters because the API bills each request of the turn that it serves, and the earlier output the model sees on a resuming request is billed as input. Lowering `max_tokens` or `server_timeout_minutes`, or setting a server tool's `max_uses`, constrains one request only and does not bound the turn as a whole.